**We use a hosted checkout page. Do I have Claude print the link in its reply?**

Not with the Claude for commerce shopping agent. In that open-source blueprint, the hosted checkout URL is never passed through the model. Your back end returns the URL, and the host renders it directly for the customer.

This fits how checkout works in the shopping agent generally. The agent's checkout step stages a summary, and the customer confirms that summary in your app. The agent fills the cart and hands off. The backend interface that connects it to your services includes no method for placing an order or moving money.